**Testing from my laptop with a regular API key, I get 403 `user_profile_not_billable`. Where do I start looking?**

Start with that key. The request's credential is the first cause to check for this error in linked billing, the beta Claude Platform OAuth feature that charges Claude API requests to a linked customer. Two credentials are accepted: your app's operator service account (the one chosen in the app's setup in the Claude Console) or a customer's access token.

Anything else is refused. That includes an API key that isn't bound to a service account, and a service account that operates no OAuth app, such as an operator that you have since replaced. Correct the request's credential. Asking the customer to link again won't fix this cause.